Makers who download models from a 3D-printing library log in through a plain password form. The developer wants to accept Claude accounts too, and is tempted to drop passwords for anyone who joins that way.

For the first goal, signing in with Claude, a Beta Service on Claude Platform, starts from a Claude sign-in button on the login page. Each click runs three steps:

1. The app sends the user to Claude.
2. It exchanges the returned code for an ID token.
3. It finds the user's account, or creates one.

Dropping other logins would lock some makers out. Some people in Claude Enterprise organizations can't sign in with Claude, even if that is how they signed up earlier. Every account in the library needs another way to log in.